**`attested` vs. `changed` vs. `renewed`**

*First week with the Compliance API. These three all sound like "someone hit save." What separates them?*

All three are saves of a Security posture attestation, recorded in the Activity Feed as `org_security_control_attestation_updated`. The difference is what existed before:

- `attested`: the control had no attestation.
- `changed`: saved again with another value.
- `renewed`: saved again with the same value, so `status` equals `previous_status`.

One case surprises people. After a `lapsed` activity, meaning the attestation ended automatically, saving the same value is recorded as `renewed`, not `attested`. Also, on or before October 23, 2026 (UTC), a same-value save could be recorded as `changed`.